**If `check_bounding_boxes.py` passes cleanly in the research-agent PDF skill, Claude can go straight to filling in the non-fillable form, right?**

No. FORMS.md in the research-agent demo of anthropics/claude-agent-sdk-demos also requires a manual inspection, with the warning "CRITICAL: Do not proceed without visually inspecting validation images". Validation images are page images on which the boxes from `fields.json` are drawn, red for entry areas and blue for labels. Claude is told to confirm that red rectangles cover only input areas and contain no text, and that blue rectangles contain label text. Checkboxes have their own criteria: the red rectangle must be centered on the checkbox square, and the blue rectangle should cover that checkbox's text label.